**Which models read Claude Opus 5.5's thinking blocks**

Claude Opus 5.5 produces `thinking` blocks that six other models can read when a conversation is replayed to them: Claude Fable 5.1, Claude Mythos 5.1, Claude Fable 5.2, Claude Mythos 5.2, Claude Opus 5.6 and Claude Sonnet 5.6. No other model reads them. When a conversation moves from Claude Opus 5.5 to a model outside that set, the Claude API drops the blocks with the reason `model_binding_mismatch` and still returns 200, in both the `"error"` and `"drop_block"` modes of `prefix_mismatch_behavior`.